A travel-planning assistant holds long conversations with a cached prompt. The early turns are light, covering destinations and dates. Later the traveler asks for a ten-day itinerary that fits several train connections and a spending limit. The developer finds that the reasoning depth that suited the small talk is too shallow for the itinerary.

Claude's adaptive thinking determines, request by request, whether to think and for how long. Effort is its main control: each level, from `low` through `medium`, `high` and `xhigh` to `max`, changes how often and how deeply Claude thinks.

When the right depth changes partway through a cached conversation, the Claude Platform feature to use is per-message effort. It fits this assistant because the need shifts in the middle of the chat, at the itinerary turn. Even a higher level does not guarantee a thinking block, so the app still handles replies without one.